# Design note: conditions behind the Claude Code VS Code shortcuts

A shortcut in the Claude Code VS Code extension may depend on where focus is, on a setting, on a version, or on what you did last. Check these conditions when a key seems to do nothing or does something unexpected.

**Focus.** Insert @-Mention Reference (`Option+K` on Mac, `Alt+K` on Windows and Linux) adds a reference to the current file and selection, and it works only while the editor is focused. The voice dictation toggle, `claude-vscode.toggleDictation` (`Cmd+D` on Mac, `Ctrl+D` on Windows and Linux), needs Claude focused instead. You can't fall back on the Command Palette for dictation, because that command isn't in it. To move focus from the editor to the prompt box, run Focus Input: `Cmd+Esc` on Mac, `Ctrl+Esc` on Linux, or `Alt+Y` on Windows, where it requires extension version 2.1.335 or later.

**Focus plus a setting.** New Session (`Cmd+N` on Mac, `Ctrl+N` on Windows and Linux) opens a new conversation only when Claude is focused and `enableNewConversationShortcut` is `true`.

**The last tab closed.** Reopen Closed Session (`Cmd+Shift+T` on Mac, `Ctrl+Shift+T` on Windows and Linux) restores the Claude session tab you most recently closed. When the most recently closed tab held a file, you get that file back instead.

**Version plus design.** Next Session and Previous Session have no shortcut. They step down or up through Session history from the current session, and they need Claude Code v2.1.339 or later with the **New Look** setting (`claudeCode.newLook`) turned on. That setting controls the design of the chat panel and the sessions list.